**Credentials and signing in the Zoom plugin's Android Meeting SDK reference**

Anthropic's knowledge-work-plugins repository on GitHub has a partner-built folder, and among its contents is the Zoom plugin, a Claude plugin for planning, building and debugging Zoom integrations. The plugin's Meeting SDK skill includes an Android reference file, `environment-variables.md`, which names six environment variables: `ZOOM_SDK_KEY`, `ZOOM_SDK_SECRET`, `ZOOM_MEETING_NUMBER`, `ZOOM_MEETING_PASSWORD`, `ZOOM_ROLE` and `ZOOM_ZAK`. For each one the file records whether it is required, what it is for and where its value is found.

Two of the six are the app's own credentials. `ZOOM_SDK_KEY` is the SDK signing identity, and `ZOOM_SDK_SECRET` is the server-side signing secret. The reference marks both as required and gives the same location for both: Zoom Marketplace -> Meeting SDK app -> App Credentials.

The description of the secret as "server-side" matches the two notes that close the file. The first note reads "Generate signatures server-side only." The second reads "Keep mobile client as consumer of short-lived tokens, not secret holder." Together the notes divide the work between two parts of an integration. A server holds the signing secret and produces the Meeting SDK signatures. The Android app, which is the mobile client, consumes short-lived tokens and holds no secret. A design that placed `ZOOM_SDK_SECRET` inside the Android app in order to sign there would go against both notes.